An independent researcher applying alone to Anthropic's Cyber Verification Program (CVP) has a single tier open to them, and an approval extends to nobody else. Organizations may apply for that tier as well, and it sets no default cap on approved users. The eligible plans are Pro, Max, Ultra, Team, and Enterprise, plus API access. This tier is Defense Access; the program's other two tiers take organizations only.